**Tab keys in the MCP Inspector TUI**

Each tab of the MCP Inspector's terminal interface (the TUI) has a one-letter key: Info `i`, Auth `a`, Resources `r`, Subscriptions `u`, Prompts `m`, Skills `k`, Tools `t`, Tasks `s`, Events `e`, Protocol `p`, Network `n`, and Console `o`. The letters are chosen to avoid collisions, so they are not always the first letter. Protocol holds `p`, which leaves `m` for Prompts. Console uses `o` because `c` is the global Connect action.